Two chores keep slipping at Arjun's developer-tools company. New issues pile up unsorted, and the documentation falls behind whenever an interface changes. As engineering manager, he asks what other teams have put on a timer.

When Anthropic introduced Claude Code routines in research preview on April 14, 2026, it reported two common patterns among early users of scheduled routines, which run a prompt on an hourly, nightly or weekly cadence. The first is backlog management: the routine triages new issues nightly, labels them, assigns them and posts a summary to Slack. The second is docs drift: the routine scans merged PRs weekly, flags docs that reference changed APIs and opens update PRs. Arjun's unsorted issues correspond to the nightly backlog management pattern, and his stale documentation corresponds to the weekly docs drift pattern.